The web tools of Claude Managed Agents, `web_search` and `web_fetch`, are the exception to self-hosted tool execution. An environment with `config.type: "self_hosted"` moves bash, file operations and code into your container, but these two tools run on Anthropic's servers for `self_hosted` and `cloud` environments alike. Control over them lives in the agent toolset, where you have two options: turn the tools off, or restrict them with `allowed_domains` / `blocked_domains`.